The `/claim-chart` skill in Anthropic's claude-for-legal repository uses the `gap` state, and a gap list, to flag elements of a civil claim with thin or no evidence. One of its civil-mode guardrails states that a "gap" does not mean "case over." The skill describes a gap as a lead that discovery, a declaration or an expert report can close, and says, "The chart shows where to dig."